**How do I call one of my MCP tools by hand?**

The MCP Inspector is open and connected to my Python MCP server. I'd like to feed one tool some arguments and see what comes back. What are the steps?

**Answer:** Open the Tools section of the MCP Inspector and select the tool, which brings up its testing interface. Fill in the required parameters, then run it to see the results. The button names depend on the inspector version. In version 2, which `mcp dev` in the Python MCP SDK now starts, the tools are already listed in the Tools tab and the run button is "Execute Tool". In version 1, you click "List Tools" first to see the available tools, and the run button is "Run Tool".